**Q: Shoppers on my site ask fuzzy things like "what should I get my niece?" Has anyone used Claude for that, and did it make money?**

Tidio's Product Recommendation Engine does this. It uses Claude to analyze vague requests, search thousands of products and make personalized recommendations. In Anthropic's customer story, Tidio CTO Marcin Gwizdała gave the example of a website selling thousands of RC toys, where a visitor says, "I'm looking for something for my eight-year-old niece." With only those details, he said, Claude can understand the request, search products, verify age-appropriateness and recommend matches in six to nine seconds; he didn't name a Claude version. One Tidio customer, Belasante, generated over $60,000 in additional revenue using the engine.